**Q: First day with the `ant` CLI. Our company uses Claude Models on Google Cloud (Anthropic managed). Do I begin with `ant auth login`?**

Skip that command; it doesn't apply to this platform. You sign in through Google's `gcloud` tool, then tell `ant` which project and workspace to use:

```bash
gcloud auth application-default login
export ANTHROPIC_GOOGLE_CLOUD_PROJECT="my-project"
export ANTHROPIC_GOOGLE_CLOUD_WORKSPACE_ID="wrkspc_..."
```

If you prefer flags to variables, `--google-cloud-project` and `--google-cloud-workspace-id` carry the same two values. Install the latest `ant` (1.43.0 or later), because versions below 1.39.0 disregard these settings. Also clear Anthropic credentials such as `ANTHROPIC_API_KEY` from the shell, since they take priority over the Google Cloud configuration.